Listing agents with the Anthropic Terraform provider, which is in public beta, requires no arguments at all, so an empty block is a complete configuration. When more control is wanted, five optional settings exist: `betas` for extra header values, `created_at_gte` and `created_at_lte` for creation-time limits, `include_archived` for archived agents, and `max_items` for a cap on results. These are the arguments of the data source `anthropic_beta_bedrock_agents`.

```hcl
data "anthropic_beta_bedrock_agents" "minimal" {}
```